`admin_consent=True` is the marker of a successful approval when a Global Administrator accepts one of the Microsoft 365 connector's apps through an admin consent link. It appears in the address of the page that Microsoft redirects to. The approval succeeded if the address contains it and has no `error` parameter, even when the page itself shows an error. After both M365 MCP Client for Claude and M365 MCP Server for Claude are approved, the administrator tells the Claude Owner that people can connect.